`RetiredKeys`, `RetiredBuckets` and `ExpiresAt` are how the C# SDK and the Go SDK spell three fields of the Enterprise Frontier Safeguards (EFS) data controls for a Google Cloud project. They correspond, in order, to `retired_keys`, `retired_buckets` and `expires_at` in the data controls API, which is in beta on the Claude API. The first two list keys and buckets that EFS has stopped using for new data, and the third is the time until which the customer must keep such a key or bucket working.